# Decision guide: add a Claude Tag domain entry or extend an existing one?

In the Claude Tag API (beta, Claude Enterprise organizations only), a Bundle's domain entries allow or block requests. Each entry selects requests through the lists in its `match` object, such as `ports`, `methods`, and `path_patterns`. When a rule must cover more requests, you can add an entry or update one, and different limits govern each choice.

| Limit | Value | Response when broken |
| --- | --- | --- |
| Entries in a Bundle | 500 | `400`, `domain_limit_exceeded` |
| Items per list in `match` | 1–100 | `400`, no error code |
| Size of a path pattern | 1–1,024 bytes | `400`, no error code |

**Add an entry when the Bundle has room.** `POST /domains` under `https://api.anthropic.com/v1/organizations/claude_tag/bundles/{bundle_id}` works until the Bundle holds 500 entries. That count includes entries added by people as well as those added through the API. Adding also suits the case where the list you would extend already has 100 items.

**Update an entry when its list has room.** `POST /domains/{domain_id}` under the same URL accepts `match` alone, `action` alone, or the two together. An update changes an existing entry without adding one to the Bundle. Anything you omit stays as stored, even within `match`.

**Check the combined list before updating.** The list you send takes the place of the old one, so it must contain the existing items that you want to keep plus the new ones. An entry with 95 path patterns can take 5 more, sent as a full list of 100. Taking 10 more would make 105 and fail.